The cash-flow-snapshot skill belongs to Anthropic's Small Business plugin, which is published in the GitHub repository anthropics/knowledge-work-plugins. Its reference file, `gotchas.md`, collects five known edge cases and connector failure modes. They are invoices already collected that still appear in QuickBooks accounts receivable (AR) aging, PayPal settlement lag that varies by transaction type, CSV column names that are inconsistent across accounting exports, fixed costs hidden in one-off accounts payable (AP) entries, and a confidence band formula that breaks when the mean payment lag is zero.